**Q: I assumed `$.theme.set` merges settings, so my Claude Code setup has one mod for colors and one for message bubbles. Why does the Desktop app's Code tab show only one of them?**

`$.theme.set` doesn't merge. Each call replaces the whole theme. When any mod in the session calls `$.theme.set` or `$.theme.clear()`, the colors, backdrop, message style, and sound from an earlier call disappear, so your two mods undo each other.

Run only one theme-setting mod at a time, and have it pass every part of the theme in the same call. Here `theme` is the theme that `makeColors` builds from your hex colors, and `style` is your message style object:

```javascript
await $.theme.set({ colors: theme, style })
```

A call that includes `style` needs Claude Code v2.1.329 or later; earlier versions reject it.